**Q: I was under the impression that a `None` default isn't allowed in a Pydantic model sent to Claude as a schema. Is that so?**

It's allowed. A Pydantic model used for structured outputs (the Claude Platform feature that makes Claude's response follow your JSON schema) can declare an optional list field whose default is `None`. The error list of an API response body is a typical example:

```python
from pydantic import BaseModel

class APIError(BaseModel):
    code: str
    detail: str

class APIResponse(BaseModel):
    status: str
    errors: list[APIError] | None = None
```

The annotation `list[APIError] | None` lets the field hold either a list of `APIError` objects or `None`, and `= None` sets the default. In the Anthropic Python SDK, this shortened `APIResponse` class goes to `client.messages.parse` as `output_format=APIResponse`, with a supported model such as `claude-opus-5-6`.